# `claude auth logout` as a Code Mode fix on cloud providers

`claude auth logout`, run after unsetting `ANTHROPIC_API_KEY`, is an alternative fix for the reason `couldn't read your organization's settings or policy`, which Claude Code shows when its experimental Code Mode (tool calls made from JavaScript) doesn't start. It applies only if you use a cloud provider and don't use an Enterprise Admin Console sign-in. The logout also removes saved MCP server logins and plugin secrets.

```bash
unset ANTHROPIC_API_KEY
claude auth logout
```